**Q: Claude Code says my calendar MCP server "is Anthropic-hosted and doesn't support local OAuth". Can I leave my entry in place and just connect it on the website too?**

Remove your entry first. A server you configured yourself can hide the claude.ai connector that uses the same URL, so the order is:

1. Delete your own entry:

```bash
claude mcp remove <name>
```

2. Open claude.ai/customize/connectors (Settings → Connectors on claude.ai) and connect the service there. Make sure you're signed in to the same account that you use in Claude Code.

After that, the connector turns up in Claude Code automatically, provided Claude Code's active authentication method is a claude.ai subscription login.